A data analyst at a furniture retailer wants Claude to sort customer reviews. Her platform team uses the Anthropic-managed option on Google Cloud and sent her two identifiers, a Google Cloud project and a workspace ID, with no hint about where they belong.

Both go into the URL path. On Google Cloud (Anthropic managed), a request to the beta Create a Message endpoint of the Messages API is sent to the host `claude.googleapis.com`, with the project after `projects/`, the location `global`, and the workspace ID after `workspaces/`. The path ends in `/invoke/v1/messages`.

```bash
curl https://claude.googleapis.com/v1/projects/$ANTHROPIC_GOOGLE_CLOUD_PROJECT/locations/global/workspaces/$ANTHROPIC_GOOGLE_CLOUD_WORKSPACE_ID/invoke/v1/messages \
    -H 'Content-Type: application/json' \
    -H 'anthropic-version: 2026-10-21' \
    -H "Authorization: Bearer $(gcloud auth application-default print-access-token)" \
    --max-time 600 \
    -d '{"max_tokens": 1024, "model": "claude-opus-5-5",
         "messages": [{"role": "user", "content": "Hello, world"}]}'
```

She sets `ANTHROPIC_GOOGLE_CLOUD_PROJECT` and `ANTHROPIC_GOOGLE_CLOUD_WORKSPACE_ID` in her shell, and the address is complete.